Planning next quarter's work for a restaurant menu translator, a team lead adds the item "move to Claude API version `2026-10-21`" and asks a Go developer what kind of change that is. The service still depends on an Anthropic Go SDK release older than 2.0.0.

The task is a dependency upgrade across a major version. All requests to the Claude API carry an API version, and with the Go SDK that version is the one that was current when the SDK's major version came out. A newer API version therefore arrives together with a new major version of the SDK. For `2026-10-21`, the target is v2, since 2.0.0 is the first release that uses it:

```bash
go get github.com/anthropics/anthropic-sdk-go/v2
```

Imports then use the path `github.com/anthropics/anthropic-sdk-go/v2`. The migration guide "Migrating to API version 2026-10-21" describes how to carry out the upgrade.